`GET /v1/organizations/usage_report/messages` is the Claude API's Get Messages Usage Report endpoint. It reports an organization's Messages API usage, aggregated into time buckets. The endpoint is marked Legacy because it belongs to the legacy Usage and Cost API. A new integration should call `GET /v1/organizations/analytics/usage` in the Usage and Cost Analytics API instead, and an integration already built on the legacy endpoint can be migrated from the Usage and Cost API.

```bash
curl -G https://api.anthropic.com/v1/organizations/usage_report/messages \
    -H 'anthropic-version: 2026-10-21' \
    -H "Authorization: Bearer $ANTHROPIC_API_KEY" \
    -d 'starting_at=2024-10-30T23:58:27.427722Z'
```